An in-house lawyer at a hardware company gets word that a competitor has been named in several patent suits. She already pays for a litigation research service at work, and she would like to look into the suits from the same Claude conversation where she drafts her memos.

If that service is Ex Parte and her company holds an Enterprise account, the Ex Parte plugin in the Claude marketplace fits. It is listed for Ex Parte Enterprise users. It lets them research U.S. patent litigation, explore legal profiles, and read existing reports and available source documents in Claude. She adds it with the "Add to Claude" button on its marketplace page. Her Ex Parte account must have MCP enabled, and record permissions and document availability apply to what she can open.